The built-in Microsoft 365 connector in Claude Desktop on third-party (3P) gained new reach in a Claude changelog entry dated Dec 10, 2026. According to that entry, the connector now works with SharePoint lists and HTML pages, OneNote, and sharing links. How much of this a user can actually do depends on what the connector's permission settings allow. Claude Desktop on third-party (3P) sends model inference through a provider that the organization configures.